Every agent on Farid's team saves researched answers in a different shape, and readers can't tell how old or how reliable an entry is. He wants one layout for all of them.

The `/customer-research` skill in Anthropic's customer-support plugin supplies a format for knowledge base entries:

```
## [Question/Topic]

**Last Verified:** [date]
**Confidence:** [level]

### Answer
[Clear, direct answer]

### Details
[Supporting detail, context, and nuance]

### Sources
[Where this information came from]

### Related Questions
[Other questions this might help answer]

### Review Notes
[When to re-verify, what might change this answer]
```

The question or topic serves as the heading. Two fields follow, Last Verified and Confidence, which show Farid's readers the entry's age and reliability. Five sections come next: Answer, Details, Sources, Related Questions and Review Notes. The last records when to check the entry again and what might change the answer.